**Our alias `acme-claude-sonnet-4` now points at a newer model. In Claude Desktop on 3P, `behavesAs` overrides the name, right?**

Not for Claude Code. `behavesAs` is the `inferenceModels` attribute that names the Claude model behind an ID the app cannot identify. When an entry's `name` includes a Claude model name together with its version, as `acme-claude-sonnet-4` does, Claude Code takes the model from the name and disregards `behavesAs`. For such an ID, `behavesAs` should hold that same model. Since your alias serves a different model, rename it so the ID contains no version, then state the real model. If that model is `claude-sonnet-5`, an entry with a new placeholder alias reads:

```json
[{"name": "acme-default", "behavesAs": "claude-sonnet-5"}]
```